A debugging endpoint on a sports league's in-house scheduling server prints every request header back to the caller. The league's developer is about to connect that server to Claude in Slack and asks whether Claude could ever read the server's key.

With a credential stored in a Claude Tag Bundle, Claude Tag doesn't give Claude the secret. No response from the Claude Tag API (beta, Claude Enterprise organizations only) holds it either, so creating, listing or retrieving a credential never returns it.

The exception matches this server. Claude reads the responses of the service that it calls, so it sees the secret if the service repeats it. A call to the endpoint that prints headers back would show Claude the key whenever the key is among those headers.